Marek does operations work for two restaurant groups and is a member of both on their staff platform. He would rather type plain requests than click through admin screens, but he wants to know whether a single action could touch both groups at once.

Both groups use Oneteam, an Employee Experience Platform, and Oneteam's connector in the Claude marketplace gives Claude native access to it. With the connector, a user can run and analyze an organisation through natural language, which covers Marek's wish to work by typing requests. His second question has a clear answer too: every tool in the connector operates on one organisation that the user belongs to. A tool call therefore concerns one of his two groups, and only organisations where he is a member. The connector lets Claude list his organisations, and its tools include `list_my_organisations`, so he can start by seeing which ones are available.